Samuel wrote code for his property-management app that listens for Zoom meeting events, and he is about to register its address. A teammate asks whether the server can prove to Zoom that it is the right one. It can't yet.

Zoom requires webhook endpoints to be validated, as the Zoom plugin's testing guide in Anthropic's knowledge-work-plugins repository explains. The challenge arrives as an `endpoint.url_validation` event. The server computes an HMAC-SHA256 hex digest of `payload.plainToken`, keyed with the webhook secret, and replies with JSON:

```javascript
app.post('/webhook', (req, res) => {
  if (req.body.event === 'endpoint.url_validation') {
    const hashForValidate = crypto
      .createHmac('sha256', ZOOM_WEBHOOK_SECRET)
      .update(req.body.payload.plainToken)
      .digest('hex');

    return res.json({
      plainToken: req.body.payload.plainToken,
      encryptedToken: hashForValidate
    });
  }

  // Handle actual events
  // ...
});
```

The response holds two fields: the original `plainToken` and the hash as `encryptedToken`. Samuel places this check ahead of his handling of actual events.